Dmitri maintains an inventory lookup server for a warehouse team. While trimming his to-do list, he notices that the one client he tests with never asks the server to describe itself, and he wonders whether he can leave that handler unwritten.

He can't, if the server targets the Model Context Protocol (MCP) specification version 2026-07-28. The method in question is `server/discover`, through which a client learns a server's protocol versions, capabilities, and identity. The obligation is lopsided: every server MUST implement `server/discover`, whereas a client is free to call it or skip it.

His test client is therefore behaving correctly when it goes straight to other requests, and that tells him nothing about his own duty. Dmitri writes the handler so that any client that does send `server/discover` gets a result.